A solo corporate lawyer handles a share sale for one client in the morning and a board question for another in the afternoon, and she wants her drafting assistant to keep the two apart. The `matter-workspace` skill in the corporate-legal (Corporate Counsel) plugin, part of Anthropic's claude-for-legal GitHub repository, is meant for that. It manages matter workspaces, each of which holds one client's or engagement's context separately from every other. The skill describes itself as a "thin file-management layer" for private practitioners who serve several clients, whether they work solo, in a small firm or in a large firm. It does not draft legal work itself. The plugin's substantive skills read it when they need to know which matter they are working in. She manages her workspaces with the `/corporate-legal:matter-workspace` command, which can create, list, switch, close or detach the active matter.